**Questions and answers: sending ten alerts without waste in StockPilot**

These answers follow the notify-templates skill, which guides Claude when the StockPilot inventory agent in Anthropic's cwc-workshops repository sends notifications.

*A task asks for a personalized alert for each of the top 10 SKUs. Should Claude call `send_slack_alert` ten times?*

No. The skill says not to call `send_slack_alert` or any subagent once per SKU, because that is "N model round-trips for template-filling". When a task explicitly wants one alert per SKU, Claude fills the alert template for each and writes every line in a single Bash command, for example a Python loop over the top-10 rows from `batch_days_of_cover.py`.

*Where do those lines go?*

They are appended to `/mnt/user/sinks/outbox.jsonl`, called the outbox. It is a JSONL file, meaning one JSON object per line. The skill's one-message example uses the fields "channel", "sku" and "message":

```bash
python -c 'import json; print(json.dumps({"channel": "ops", "sku": "SKU-0012", "message": "..."}))' \
  >> /mnt/user/sinks/outbox.jsonl
```

*Why use Python rather than `echo`?*

Messages can contain newlines, and `json.dumps` escapes them. The skill warns that a raw `echo` would break the JSONL.

*What does Claude say once the batch is written?*

Its final response has two parts. One is a short confirmation, for which the skill's example is "✓ 10 alerts sent to ops — see outbox". The other is a compact table showing SKU, on-hand quantity and days of cover.

*Should the reply repeat the alerts themselves?*

It should not. The full alert text is already in the outbox, so the skill tells Claude not to echo it.